**Good news, our nodes finally run Kata, so we've moved self-hosted Claude Managed Agents off `runc`. The older sessions move over too, don't they?**

They don't. Sessions from before the move keep running under `runc`, the standard container runtime, whether you switched to gVisor or to Kata. You end them by archiving them, and the order of steps matters. Archiving a session deletes its `/workspace` volume, so first copy out any files that you need, and archive the session afterward. Until then, the commands in those earlier sessions still share the node's kernel, as they did before the switch.